**Runnable versus trustworthy evals**

An eval can execute cleanly, print a plausible score and still be wrong. The `/claude-api hillclimb` flow, which improves a Claude-powered app through rounds of measurement and change, therefore treats two properties separately.

| | Step 0 | Step 0.5 |
|---|---|---|
| Question | Does a runnable eval exist? | Can this eval be climbed? |
| Risk addressed | Iterating with nothing to measure | A harness that reports misleading numbers |

Both steps are prerequisites, and clearing the first says nothing about the second.

The second step exists because a faulty measurement does active damage. A team whose eval is broken watches a number rise, concludes that it has won, and ships nothing of value, because the thing that improved was an artifact. That result is worse than never having run the loop, so the proof of trustworthiness comes before any round is spent.

Two layers of checking supply the proof. The broader layer is the eval audit, which examines the cases, the runner and the grader. Its origin matters: an eval that was not built through `/claude-api build-eval` has not received these checks.

The narrower layer is the set of checks that must pass before round 1. Examples include recomputing the headline number from raw per-case results and spot-checking the grading on baseline failures. Each check earned its place because the failure that it catches has silently wrecked a run. These checks are a subset of the audit checklist, so passing them leaves the rest of the audit still to be done.